Several Slack channels, or an entire workspace, may need Claude to hold identical access. A pipeline may be responsible for granting each team its tools. Access handed to a channel or workspace may later have to be withdrawn, and the instructions that go with a set of tools may need revising. All four needs point to one Claude Tag feature: the Bundle, which names a set of access and can carry instructions for Claude. Code works with Bundles through the Claude Tag API, available in beta and solely to Claude Enterprise organizations.